Content that interleaves words with visuals needs a multimodal embedding model, which a Claude developer can get from the outside vendor Voyage AI by MongoDB. If video is in the mix, `voyage-multimodal-3.5` handles text, images, and videos, defaulting to 1024 dimensions with 256, 512, and 2048 available. The older `voyage-multimodal-3` covers text plus content-rich images like screenshots of PDFs, slides, tables, and figures, and always returns 1024 dimensions. Context is 32,000 tokens either way. Skip `embed()` for these models and call `multimodal_embed()`.